A computational chemist wonders how a small input file gets from her laptop onto the cluster's storage, and where a quick scoring script can run without taking a GPU.

Binder Gauntlet, the binder design plugin in Anthropic's anthropics/life-sciences repository, handles both in its Kubernetes version of Route B, where each GPU step is a batch job, with a small utility pod. The pod mounts the same work volume that the jobs mount at `/work` and simply sleeps, which gives `kubectl cp` and `kubectl exec` somewhere to land. Small inputs go onto the volume, and small outputs come back, with `kubectl cp` against that pod. Short CPU commands, such as listing a folder or running a scoring script over confidence files, run there with `kubectl exec`. The example file `workspace.example.yaml` gives the shape of both the volume and the pod.